A tooling lead reopening an old study finds a design-variant file marked version 2, naming a CAD system that the current format no longer lists, and wants to know what changed. The file follows the variant manifest contract of the claude-for-manufacturing plugin (GitHub repository anthropics/claude-plugins-official), which defines what the `design-space-explore` skill hands to the `trade-study-report` skill.

Version 3 of that contract (2026-10-13) removed the second CAD backend from the allowed values of the `cad_backend` field, because it was never wired up. Nothing else changed in version 3. A version 2 manifest that still carries the removed value is read under the contract's missing-behavior rules for the consumer: `trade-study-report` reads the rows as given and says the named backend is not supported, so its document references cannot be reopened.